A newsroom's research agent runs on Claude Sonnet 5 and delegates to subagents on Claude Opus 4.8. When an editor tries to add a new house-style rule partway through a session, the request fails with `model_does_not_support_mid_conversation_system`. The developer is puzzled, since Claude Opus 4.8 is a supported model.

The rule was sent as a `system.message`, the Claude Managed Agents event that appends system context mid-session. That event lands on the primary thread only, so the platform checks just the agent's primary model and ignores subagent models. Here the primary model is Claude Sonnet 5, which is unsupported, and the event is rejected with that validation error.

The fix is a supported primary model, for example Claude Sonnet 5.5 or later, or Claude Opus 4.8 or later. The check works the same in reverse: a subagent on Claude Sonnet 5 wouldn't cause rejection under a supported primary model.